To get headlines and copy from Claude Cowork that sound like the company and not like a template, point Claude to the style guide. The brand guidelines file goes in the working folder that Claude reads from, and the prompt refers to it. In a campaign-brief request, the wording that does this is "consistent with our brand guidelines."